**Python SDK, Claude Enterprise: adding a user to an RBAC group. Where does the group ID go?**

It goes first, as a positional argument, and the user follows as the `user_id` keyword. RBAC groups can grant access through a custom role, as with an incident-responders group that a member joins for the length of an incident. The method is in the SDK's beta namespace:

```python
client = anthropic.Anthropic()

member = client.beta.organization.rbac_groups.members.add(
    "rbac_group_01UvWxYzAbCdEfGhIjKlMn", user_id="user_01AbCdEfGh"
)

print(member.user_id)
print(member.rbac_group_id)
```

The result exposes `user_id` and `rbac_group_id`. Those are the same two values that appear in the path for undoing the membership: `DELETE /v1/organizations/rbac_groups/{rbac_group_id}/members/{user_id}`.